# From Tool Output to Interactive Interface: What MCP Apps Add

The Model Context Protocol (MCP) connects a host, which is the application where a person talks with a language model, to servers that offer tools. A traditional MCP tool returns text, images, resources or structured data, and the host displays that output as part of the conversation.

Some tasks need more than reading, because the person has to interact with the data. MCP Apps serve those cases. They are interactive UI applications that render inside MCP hosts such as Claude Desktop, and they let a server return an HTML interface, for example a data visualization, a form or a dashboard, that appears directly in the chat.

MCP Apps extend the tool pattern. A tool may declare a reference to an interactive UI in its tool description, and the host renders that UI in place. Two MCP primitives work together:

1. A **tool** that declares a UI resource in its description.
2. A **UI resource** that renders data as an interactive HTML interface.

The link between them is the `_meta.ui.resourceUri` field of the tool description, which points to a resource with the `ui://` scheme. In this fragment the address is an invented example:

```json
{
  "_meta": {
    "ui": {
      "resourceUri": "ui://sales-dashboard"
    }
  }
}
```

Since the reference sits in the description and not in a result, the host knows about the interface before the model calls the tool. It can preload the resource ahead of the call, and preloading enables features such as streaming tool inputs to the app.